**`document.requestStorageAccess()` and sessions in embedded sites**

`document.requestStorageAccess()` is rejected in a website embedded in an MCP App in Claude, and Claude passes the site no session. A session has to be kept inside the frame. Set `ui.domain` on the view's `ui://` resource, which lets the site use `localStorage` in the frame, plus cookies in browsers that allow cookies in embedded sites. Give the session cookie these attributes:

```text
SameSite=None; Secure; Partitioned
```

Don't depend on a session from another tab.